# The moment before the first turn

A turn in Claude Managed Agents is a stretch of work by the agent inside a session. When the create request arrives, no turn has happened, and that explains most of what `initial_events`, the list of events sent with the request, will refuse.

Three event types are replies to something the agent did: `user.tool_confirmation`, `user.tool_result` and `user.custom_tool_result`. With no agent turn in existence, they have nothing to answer, so the platform rejects them. `user.interrupt` is refused for a parallel reason, since there is no turn to stop.

Two types remain: `user.message` and `user.define_outcome`. A session accepts up to 50 events drawn from those two. `system.message` is excluded as well, which is a difference from scheduled deployments, whose own `initial_events` field does allow it.

Accepted events get no special treatment. The platform handles them just as it would if the client had created the session and posted them to the send-events endpoint straight afterwards. The content rules for each event are the ones that endpoint applies. Working through the list in order, the platform validates each event, assigns it an ID and persists it, and all of this finishes before the create response is returned.

This equivalence shortens the start of an outcome-driven session. The longer route has two requests, one to create the session and one to send the outcome event. The shorter route places a single `user.define_outcome`, with its `rubric`, in `initial_events`, so the create call does both jobs. A second outcome event in the list, or a missing rubric, makes the request fail with 400.